A user can get an arbitrary MCP server loaded through Claude Code's `--mcp-config` flag simply by labeling it with a name the administrator has permitted. Restricting what really runs takes a managed allowlist that identifies servers by command or URL. The gap exists because Claude Code looks at nothing but the name when it applies `allowedMcpConfigFlagServers`, the managed setting (v2.1.359 or later) that admits an app's servers while `disableSideloadFlags` is on.